A grant writer at a nonprofit opens claude.ai on Monday, and the add-on she relies on for drafting proposals is unavailable. She can't add a new one either, and the nonprofit's own house-style skill has stopped working.

These symptoms match a Claude Team or Enterprise organization that has turned plugins and skills off for everyone. In claude.ai, members then can't add or use plugins, and the organization's own skills are off as well. She can confirm it on **Customize > Plugins**, or **Plugins** if her sidebar shows that instead. A notice there says that Skills is turned off, with wording such as **Skills must be enabled in order to use plugins.**

The fix sits with an Owner, who turns the switch for plugins and skills back on under **Policy** in **Organization settings**.